**How to monitor a self-hosted Managed Agents work queue from Python**

In Claude Managed Agents (beta, header `managed-agents-2026-04-01`), a self-hosted environment has a work queue, and your workers claim items from it to run sessions. One call reports the state of that queue: `GET /v1/environments/{environment_id}/work/stats`.

1. Run the check from your monitoring or operations tooling, authenticated with your organization API key. It doesn't belong inside the worker.
2. Set `ANTHROPIC_ENVIRONMENT_ID` to the environment you want to inspect.
3. Call the Python SDK:

```python
import os

import anthropic

client = anthropic.Anthropic()

stats = client.beta.environments.work.stats(os.environ["ANTHROPIC_ENVIRONMENT_ID"])
print(f"depth={stats.depth} pending={stats.pending}")
```

The response has the type `work_queue_stats`:

```json
{
  "type": "work_queue_stats",
  "depth": 0,
  "pending": 0,
  "oldest_queued_at": null,
  "workers_polling": 0
}
```

4. Read `depth` first when you think about capacity. It is the number of items that no worker has claimed yet, so it is the figure to drive fleet scaling or a backlog alert.
5. Read `workers_polling` for liveness. It counts the workers that polled within the last 30 seconds. In the sample response above the value is 0, which means no worker polled during that window.

Your monitoring code has no part in claiming work or keeping a claim alive. The worker helpers run that loop for you, so those endpoints are not ones you call yourself.